**Q: Which chores around tool use do the Anthropic SDKs handle so I don't have to?**

Three helpers and one hook are worth knowing.

- The **tool runner** runs the tool-use loop: when Claude calls your tools, it executes them and sends the results back.
- **Memory tool helpers** handle the interface and tool-use loop of the memory tool, which stores information across conversations, so your code supplies only the storage.
- The **tool runner compaction helper** is a method on the tool runner. It sends the compaction request, which replaces earlier messages with a summary, once the current turn and its tool calls finish.
- **SDK middleware** is a hook that runs your code before each request is sent and after its response is received.